**When Claude registers my notebook in Claude Cookbooks, where do the title and blurb come from, and how long is the blurb supposed to be?**

The `add-registry` command in anthropics/claude-cookbooks gives Claude two options for the `title` field of a `registry.yaml` entry: extract it from the notebook's first heading, or create a concise, descriptive one. Its style guidelines point to existing entries as examples of good titles. For the `description` field, Claude is told to write a brief summary of 1-2 sentences covering what the notebook teaches. The target length is about 15-20 words, and the focus should be on what the user will learn or build.